# Office hours: "Can I delete the odd entries in our Bundle?"

A new engineer and a senior colleague discuss the Claude Tag API, which is in beta for Claude Enterprise organizations only.

**Engineer:** Get Bundle Plugins returned our support Bundle's whole list in one response, and some entries look wrong. One isn't even a plugin ID.

**Colleague:** That read has no pagination and returns everything the Bundle holds. Entries stored through claude.ai needn't be plugin IDs. You can also see plugins hidden from members after they were added, and ones that stopped loading because they were deleted, withheld by content scanning or hidden with their marketplace.

**Engineer:** Which ones are dead?

**Colleague:** The response won't say whether a plugin loads. The API lets you return all of them unchanged, though.

**Engineer:** I could send just the IDs from our config file.

**Colleague:** Update Bundle Plugins would then remove everything else. Your file may be behind: people edit the list in claude.ai, read-only mode doesn't stop them, and connecting a credential for some services makes claude.ai add Anthropic's plugin for that service. Read the live list, then merge in whatever arrived since your last request.

**Engineer:** If I drop one by mistake, can't I resend it?

**Colleague:** Not always. The API restores a removed plugin only when our organization has no restriction on changes and the plugin still satisfies the conditions for adding plugins.

**Engineer:** And if a setting blocks it?

**Colleague:** You might have to clear its `not_available` or group settings, which can make it available to more members. Write those settings down first, and put them back once the plugin is in every Bundle again.